**Compliance API says my version "is not a valid version"**

I'm new to the Claude Compliance API. I put a year and month in the version header and got this:

```text
anthropic-version: "2026-10" is not a valid version
```

Would a different endpoint accept it?

**Answer:** No. Every Compliance API endpoint returns this 400 `invalid_request_error` when the `anthropic-version` header holds something other than an available API version. An empty value triggers the same error. The quoted part of the message repeats what you sent, so here the server received `2026-10`. Check that echo first when debugging, since it shows what your client really put in the header. Replace the value with one of the listed API versions and send the request again.